**`policy_attestations` on a user profile**

`policy_attestations` is a map on the Claude API's beta `BetaUserProfile` object, keyed by attestation key such as `efs_edc_20261119`. Each value says how the platform established the attestation. Type `list` carries an `eligibility_list_id`, the eligibility list version in which the platform found the end customer. Type `policy` means the platform applied the policy's definition itself, and `unspecified` means the attestation was recorded without saying how. Reading the map needs the `platform-efs-attestation-2026-11-05` beta header; without it the field can be `{}` whatever the profile holds.

```json
{
  "policy_attestations": {
    "efs_edc_20261119": { "type": "policy" }
  }
}
```